`ENABLE_MEMORY` is the third switch in `config.py` of the Agent SDK workshop's guided demo, a Python company-briefing agent on the Claude Agent SDK. Setting it alongside the first two starts Stage 3:

```python
ENABLE_TOOLS = True
ENABLE_SUBAGENTS = True
ENABLE_MEMORY = True
```

Run `./workshop demo` and express a preference, such as "keep briefings under 200 words." Watch for the `claude-sonnet-4-6` agent to make a `save_memory` tool call. After you exit and run again, the memory loads before the agent starts, and the briefing should honor the preference without you repeating it.